**Q: If I add Events to my MCP server, will clients that have never heard of it start receiving strange messages? I'd hate to break people's existing setups.**

They won't. Under SEP-3415 (the MCP Events extension, created 2026-10-05, for protocol revision `2026-07-28` and later), all `events/*` requests start from the client. The extension adds only one message outside those requests: `notifications/events/list_changed`, which signals that the server's event types have changed. A client receives it only if it opts in on a `subscriptions/listen` stream, by setting `eventsListChanged` to true in the `notifications` filter.

A client that never opts in never gets that notification. The guarantee also runs in both directions: neither the client nor the server changes its core protocol behavior when the other party does not support Events.